The `confirm` option, the approval callback of the Anthropic TypeScript SDK's beta computer toolset (`computer_toolset_20260801`), is mandatory in some configurations and optional in others. The `BetaAbstractComputerToolset20260801` constructor insists on one as long as any of the `type`, `key` or `hold_key` tools is enabled. When all three are off you may omit it, but then no call is checked with anyone before it runs, and that includes clicks. The `text` of a click, scroll or drag can still press keys in that case.

```ts
// MyDesktop extends BetaAbstractComputerToolset20260801
const desktop = new MyDesktop(backend, { confirm });
```